**I've been treating `iat` as the moment the user last logged in to Claude. A teammate says that's wrong. Who's right?**

Your teammate. In an ID token from signing in with Claude (beta), `iat` is when the token was issued. The time that the person last authenticated to Claude is `auth_time`.

A companion claim, `amr`, says how they signed in. It's an array with one value:

- `otp` means an emailed sign-in link, a sign-in code, or an organization invite link.
- `fed` means Google, Apple, Microsoft, or single sign-on.

For any other case, `amr` is absent. An ID token from a refresh has neither `auth_time` nor `amr`, so read them from the token that you receive at sign-in.